**Do I have to tell the Claude API which version I want, or does it pick one for me?**

You have to tell it. Every request to the Claude API must carry an `anthropic-version` request header, whose value is a date that identifies the API version:

```
anthropic-version: 2026-10-21
```

Who adds the header depends on how you call the API. If you build HTTP requests yourself, with curl or a general-purpose HTTP library, it's your job to include it on each call. Anthropic's client SDKs set `anthropic-version` automatically, which is why developers who have only used an SDK may never have typed it. Remember it when you port an SDK call to raw HTTP.